**Q: Death is our primary outcome. Does each one trigger an immediate report to the sponsor, or do we follow the protocol's own process?**

It depends on the evidence about cause. Under 21 CFR 312.64(b), quoted in the FDA clinical protocol template of Anthropic's clinical-trial-protocol skill, study endpoints that are serious adverse events, such as all-cause mortality, must be reported in accordance with the protocol. The exception applies when there is evidence suggesting a causal relationship between the drug and the event; the regulation's example is death from anaphylaxis. In that case, the investigator must immediately report the event to the sponsor.